**Where do the two policy advisor files in the openshell-policy quickstart come from? Did Anthropic write them?**

No, they are NVIDIA's. In Anthropic's claude-quickstarts repository, the `managed-agents/self-hosted-sandboxes/openshell-policy` quickstart has a directory called `sandbox/openshell-skills`, and the two files in it make up NVIDIA OpenShell's policy advisor guide. OpenShell is the NVIDIA sandbox in which these quickstarts run the tools of a Claude Managed Agents session. Both files were copied unmodified from OpenShell v0.1.2, where they live under `crates/openshell-supervisor-process/src/skills`. Anyone who wants to compare them with the originals can find that directory at the v0.1.2 tag of NVIDIA's repository: https://github.com/NVIDIA/OpenShell/tree/v0.1.2/crates/openshell-supervisor-process/src/skills.